An AWS administrator keeps getting a 400 error when starting a session on a reporting agent her team has used for some time. She named one valid IAM role in the request and has inspected the agent's API responses without finding anything that restricts roles.

With Claude Managed Agents on Amazon Bedrock (beta), an agent can have a list of allowed roles that no response shows. If it has one, the role the session runs as must be in that list, or `POST /anthropic/v1/sessions` fails with a 400 error. The check covers a role named in `execution_identity`, the field for the session's IAM role, and it applies equally when the session takes the agent's role, so leaving the field out does not bypass it. When this is the cause, the remedy is to use a new agent, which has no list, and create the session on that agent.